During a code review at an event booking company, Helga notices that a junior colleague embedded the support staff's console in a frame with no browser permissions listed. She wants the exact list to add.

For the Zoom Cobrowse agent portal, the get-started guide in the partner-built Zoom plugin for Claude puts five permissions in the iframe's `allow` attribute and says the attribute must include them:

```html
<iframe
  id="agent-iframe"
  src=""
  allow="autoplay *; camera *; microphone *; display-capture *; geolocation *;"
></iframe>
```

Each entry has its own purpose. `autoplay *` permits auto-playing media, `camera *` and `microphone *` grant camera and microphone access, `display-capture *` covers screen capture, and `geolocation *` covers location services. Helga asks her colleague to copy the attribute as written, with an asterisk and a semicolon after every permission name.